**Why did one plugin ignore our marketplace default?**

*I changed the default installation setting on a Claude Enterprise marketplace. Most plugins in it followed, and one didn't.*

That plugin probably holds its own organization-wide setting. In the Plugins API, an organization-owned plugin's organization-wide value resolves in order: its own organization-wide setting, then the default of its marketplace (the container it lives in), then `not_available`. The result appears in `organization_installation_preference`. While the value comes from the marketplace default, the plugin also reports `organization_installation_preference_inherited: true`.

Once someone sets the organization-wide value on a plugin, inheritance stops. To make the plugin follow the marketplace default again, remove its organization-wide setting with `DELETE /v1/organizations/plugins/{plugin_id}/installation_settings/{target}`.